Isolate, the second step of the `/debug` skill in Anthropic's Engineering plugin (knowledge-work-plugins repository), comes after the problem has been reproduced. In this step the session narrows down the component, service, or code path involved. It also checks recent changes, which the skill lists as deploys, config changes, and dependencies, and it reviews logs and error messages.